**`<monitoring-range>` in the runner egress rule**

`<monitoring-range>` is a placeholder in the example nftables egress rule for Claude Code self-hosted runners on a Linux VM behind the self-hosted Agent Proxy (public beta). It appears in the line that lets monitoring read the runner's health port:

```text
ip daddr <monitoring-range> tcp sport 8080 ct direction reply accept
```

Substitute the address range that reads the health port. If no other machine reads that port, remove the whole line. The rule uses `8080` for health and `22` for SSH, so edit those numbers when your ports differ. Session metrics need a copy of this line for port `9464`.